# Submission statuses in the Claude directory

The Claude directory is the catalog of listings shared by claude.ai, the Claude desktop and mobile apps, and Cowork. Developers submit two kinds of things to it, plugin bundles and MCP connectors, and they follow each submission in the developer portal at claude.ai/directory/manage. The portal shows one status per submission. That status tells the developer whether Anthropic is working on the submission, whether it is waiting on the developer, or whether it is live. Review time isn't fixed.

The two kinds of submission have separate sets of statuses, shown in different places.

**Plugin bundles.** Open the plugin from **Submissions**. The status sits next to the plugin's name, and a card beneath it explains what happens next. There are nine statuses: Draft, Scanning, Needs changes, In review, Approved, Published, Not live yet, Delisted and Withdrawn.

**MCP connectors.** Open the connector from the portal's list of submissions. A card at the top of its page gives the status, one sentence about it, and the next step when there is one. There are six statuses: Draft, In review, Changes requested, Not approved, Approved and Published.

A connector submission doesn't pass through all six. Anthropic scans every connector submission automatically and, by default, approves it as a Community connector, which the developer then publishes. Some submissions are also reviewed by a person. Both the scan and a human reviewer are able to ask for changes or to decline the listing.